**Q: `mcp.ToMessage` used to accept whatever role I fed it. Now I get an `*mcp.UnsupportedValueError`. Is this a regression in the Claude Go SDK?**

It is a deliberate change in v2 of the Claude API Go SDK, the major version that uses API version `2026-10-21`. In v1, `mcp.ToMessage` carried any role over into the resulting message. In v2 the accepted roles are `user` and `assistant`, and every other role makes the function return an `*mcp.UnsupportedValueError`.

When you upgrade, look at the roles that can reach your `mcp.ToMessage` calls, and handle the returned error wherever a role outside those two is possible.